Someone who wants to edit, generate or organize PDF files without leaving a conversation with Claude can do it through a plugin in the Claude marketplace. The listing for that plugin invites users to "Connect pdf.net to edit, generate, and organize PDFs in Claude." The plugin is named PDF.net, after the pdf.net service that it links to Claude.